When Zoom Smart Embed emits an event type that an integration has no handling for, the integration should write it to structured logs and avoid a hard failure. This keeps a record of the unfamiliar event without turning it into a fatal error. The practice is one of the security and resilience items in the Smart Embed Event Contract, a phone-skill reference of the Zoom plugin for Claude in Anthropic's knowledge-work-plugins repository.